A host file named `mcp-proxy.yaml` appears under a different path inside the proxy container of the MCP tunnels quickstart on Claude Platform (research preview). The mount `./config/mcp-proxy.yaml:/etc/mcp-gateway/config.yaml:ro` places it at `/etc/mcp-gateway/config.yaml`. A second mount, `./data:/data:ro`, exposes the certificate files, and `:ro` makes both mounts read-only. The container runs `us-docker.pkg.dev/anthropic-public-registry/images/mcp-proxy`, fixed to a sha256 digest. These settings define the `mcp-proxy` service in `docker-compose.yaml`.